Starting a proposal with the client's numbers instead of "we are pleased" is the Data-driven edit in one sample rewrite. Stripping out filler until each sentence holds information is the Direct edit, and stating outcomes as figures along with a clear timeline for implementation is the Confident one. All three appear in the enterprise proposal executive summary example, built on a fictional B2B SaaS company, in before-after-examples.md of the Brand Voice plugin by Tribe AI for Claude Cowork.